**Search forms for `claude-code.d.ts`**

`claude-code.d.ts`, the type declarations file for Claude Code mods, is searched with a different pattern for each kind of name:

| Kind of name | Pattern | Example |
| :- | :- | :- |
| Event | Name in quotes | `'tool.call'` |
| A hook's `next` argument | Fixed text | `type Next<` |
| Mods API method | Namespace, colon, brace | `fs: {` for `$.fs.write` |
| Render site's props | Site name and colon | `AbovePrompt:` |
| Element's props | Element name plus `Props` | `ButtonProps` |

An event's entry names the type that holds the event's fields, so that type is the next thing to search for.